Gareth sells coffee beans wholesale, and his accountant keeps emailing to ask what a mystery charge was or why a bill appears twice. He would prefer to catch these before handing anything over.

The /close-month workflow in the Claude for Small Business plugin includes a step for this. After reconciling accounting against payments, Claude flags items that need a second look: uncategorized transactions, likely duplicates and expenses without a receipt. Sorting the flags is Gareth's part. He tells Claude in ordinary language what each one is, for instance "the Coastline charge is packaging, cost of goods," and Claude updates the reconciliation spreadsheet. Once the flags are sorted, Claude writes the close packet, which is that spreadsheet plus a one-page summary for the accountant.